**Is there a way to let Claude log into websites for our staff without it seeing their passwords?**

Yes, for macOS users. 1Password for Claude lets Claude complete tasks that require signing in, while 1Password fills the credential directly on the page. Claude never sees the password, and it never sees the one-time code either. The integration requires Claude in Chrome, the browser extension that lets Claude read, click, and navigate websites, along with Claude Desktop and the 1Password desktop app and browser extension, all on a Mac. On Team and Enterprise plans, 1Password for Claude is off by default for the organization, so nobody can use it until it has been enabled.